**Q: Our team just moved Claude Code over to Amazon Bedrock. Is it still sending usage stats and crash reports to Anthropic like it did before?**

Not by default. When Claude Code runs through Amazon Bedrock, Google Cloud's Agent Platform, Microsoft Foundry or Claude Platform on AWS, three services start out disabled: telemetry (usage metrics), error reporting, and bug reporting (`/feedback` reports).

Two services are exceptions and run by default on every provider. One is the session quality survey, the "How is Claude doing this session?" prompt. The other is the WebFetch domain safety check, which sends a hostname to `api.anthropic.com` before a URL is fetched.

Metrics can also default to on for those four providers if a host platform sets `CLAUDE_CODE_PROVIDER_MANAGED_BY_HOST`.